The browser's own PDF viewer handles documents in the full report of the claude-api skill's eval hill-climbing workflow, and generated web pages get a scrollable, sandboxed iframe. A reviewer of the Claude app's transcripts can hide either one and show it again with a Hide/Show toggle. The runner selects between these displays through the attachment's `kind`: `pdf` for the first and `html` for the second.